**Getting just the letter of a multiple-choice answer**

Kenji builds quiz software and strips sentences of preamble from Claude's replies to find the chosen letter. He would prefer to start the answer himself and let Claude finish it.

The Messages API calls this prefill, and it also applies to the `params` of a request in the Message Batches API (beta endpoint `POST /v1/messages/batches`). When the final entry in `messages` has the `assistant` role, the response continues immediately from that content, which constrains part of the response:

```json
[
  {"role": "user", "content": "What's the Greek name for Sun? (A) Sol (B) Helios (C) Sun"},
  {"role": "assistant", "content": "The best answer is ("}
]
```

Not every model allows it. On models that don't support prefill, creating a message that ends with a partial `assistant` response returns a 400 error, so Kenji must confirm that his model supports prefill before relying on it.